**Three questions before connecting MCP clients and servers**

How will the server be deployed, what functionality does it need, and what scaling constraints apply? An engineer building on the Model Context Protocol (MCP) should answer all three questions when deciding how messages move between client and server. The answers guide the selection of an MCP transport method, with STDIO and StreamableHTTP among the options.